**Decision Guide: The Three Requirements Behind SK Telecom's Choice of Claude**

SK Telecom (SKT) evaluated multiple large language models (LLMs) for customer service before selecting Claude. Anthropic's case study records three requirements, restated here as the questions they answered. The quotations are from Eric Davis, Head of AI Tech Collaboration Group at SKT.

**1. Is the brand safe?** Brand safety came first. "For us, brand safety is crucial—anything that tarnishes the brand is just a no-go. Anthropic's huge focus on safety really stood out," Davis said.

**2. Does the model communicate naturally?** Cultural nuance and empathy are essential in Korean customer service. "Claude is more relatable and creative," said Davis. The case study, which does not identify the Claude version evaluated, reports that other AI models generated formal, detached responses, while Claude demonstrated the cultural sensitivity needed for natural conversations across regional dialects.

**3. Does the deployment perform to standard?** The case study describes the Amazon Bedrock integration as the final breakthrough. "We dedicated a lot of effort with Bedrock in terms of getting the performance there," Davis said. He defined the target broadly: "Performance wasn't just about model accuracy—the throughput and latency had to meet our standards."

Two further points bear on the third question. According to the case study, Amazon Bedrock allowed SKT to serve its custom models and to scale resources rapidly for a stable launch of large-scale LLM services. It also credits close collaboration between AWS and Anthropic with swift issue resolution and an efficient deployment process.